**I'm building a chart of "top security concerns" by grouping all plugins on `content_scan.reason`. Can I count every non-null value as a concern?**

No, filter first. In the Claude Enterprise Plugins API, `reason` does two jobs, depending on the other fields of `content_scan`. When `assessment` is `warn` or `fail`, it names the main concern the scan found. When `status` is `errored`, meaning no result can be reported, it explains why there is no `assessment`. That second kind describes the missing verdict and is not a finding about the plugin.

Count only the rows whose `assessment` is `warn` or `fail`, and report errored scans separately. Everywhere else, including `pass`, `unknown`, and scans still `processing`, `reason` is `null`.